**What's off limits to send in a Binder Gauntlet session?**

The Binder Gauntlet guide in Anthropic's anthropics/life-sciences repository names four things not to send: patient-derived sequences or data, protected health information (PHI), sequences or structures you do not have the right to process, and anything outside your declared use case. It adds that during the beta, no Business Associate Agreement (BAA) covers the program the skill runs in. PHI workloads are therefore out of scope, and an organisation set up under a BAA cannot receive a grant.